A travel-booking company's engineer is hand-building URLs to download blocks of hashes from the organization's Access Transparency log. Some requests get `400`, others `404`, and he wants to tell them apart.

These blocks are tiles of the transparency log (beta, for eligible customers), read through the Compliance API at `GET /v1/compliance/transparency_log/tile/{level}/{index}`. Their addresses match the C2SP tlog-tiles specification exactly. That covers the path grammar for `{level}` and `{index}`, the `x001/234` form that indexes take in large trees, and the `.p/{width}` suffix for a partial tile, one that has not yet filled.

A `400` tells him that the `level`, `index`, or partial-tile width is malformed, so his URL builder needs correcting against tlog-tiles. A tile position past the current tree size produces `404`.